# How to Build a New Airflow DAG with the Data Engineering Plugin

The Data Engineering plugin, found in the Claude plugin marketplace, puts pipeline authoring, warehouse exploration and Apache Airflow management inside a coding workflow. These steps cover authoring a DAG (directed acyclic graph), the form in which Airflow defines a pipeline.

**1. State the pipeline in natural language.** The plugin is used by asking questions and giving commands. Its marketplace listing offers this example of a request for a new pipeline:

> "Create a new DAG that ingests data from S3 into Snowflake every hour"

That one sentence names a source (S3), a destination (Snowflake) and a schedule (every hour).

**2. Follow the guided workflow.** New DAGs are authored in six stages, in this order:

Discover → Plan → Implement → Validate → Test → Iterate

Discover and Plan come before Implement. Validate and Test follow it, and Iterate is the last stage.

**3. Validate before deploying.** The plugin has built-in validation commands whose purpose is to catch errors before a DAG is deployed.

**4. Add dbt if the pipeline uses it.** The plugin integrates dbt projects into Airflow through Astronomer Cosmos, and it supports multiple execution modes and parsing strategies. The listing's example command for this task is:

> "Set up a dbt project with Cosmos in my Airflow environment"

Once a pipeline is running, questions about it take the same plain form, as in the listed prompt "Why did my ETL pipeline fail last night?"